**Before I add a vector database to our Claude ticket router, is there any measured evidence that retrieving examples helps?**

Yes. Retrieving relevant examples through similarity search has been shown to raise classification accuracy from 71 percent to 93 percent. The method searches a dataset of examples with a vector database and pulls out the ones most relevant to the query being classified. Anthropic's classification recipe lays it out in detail: https://platform.claude.com/cookbook/capabilities-classification-guide

In ticket routing on the Claude API, the approach is intended for highly variable support requests, where one prompt can't easily hold enough examples. Run your own test cases against your accuracy threshold to see what it delivers on your tickets.